Skill metadata, meaning the name and description of an Agent Skill, is what Claude gets first when a Messages API request specifies Skills in its `container`. The metadata for every listed Skill arrives in the system prompt. From there, a supported model such as `claude-opus-5-6` automatically loads and uses a Skill when it is relevant to the request, and the Skill's full instructions are loaded only when needed. Skills run through the code execution tool, which the request must include.